On Get Plugin (`GET /v1/organizations/plugins/{plugin_id}`), part of the Claude API's Plugins API for Claude Enterprise organizations, the `organization_id` query parameter is restricted for most keys. Only a `read:org_audit` or `read:compliance_org_data` key created for all of a parent organization's linked organizations can use it to read a child organization. Any other key may pass nothing but its own organization's ID. Naming a different organization with such a key returns a 404.